Rosa wrote a monitor that times each Claude Code hook by waiting for its `hook_started` event in the stream. She runs this command:

```bash
claude -p --output-format stream-json --verbose --include-hook-events "query"
```

Her `PreCompact` hook clearly runs, yet the monitor never records a start for it.

This is how Claude Code behaves. Although `--include-hook-events` adds hook lifecycle events to the output, some hook events never yield `hook_started`; `Notification`, `SessionEnd`, `PreCompact` and `PostCompact` are examples. Two other signals remain for them. Claude Code emits `hook_progress` while a command hook that runs longer than one second produces output. It emits `hook_response` only when a hook running in the background finishes. Rosa's monitor therefore can't depend on a start event for these hooks and has to work from those two conditional signals.